On Monday morning a junior engineer asks Claude to check a login screen, and the simulator pane in Claude Code Desktop (public beta, macOS) shows "Claude's iOS Simulator tools are turned off by your organization." She hasn't changed anything herself.

The message means her company set at least one of three things:

- It requires the sandbox in managed settings, which can turn the tools off on Claude Desktop v5.1231.0 or later.
- It sets Claude Desktop's `allowedWorkspaceFolders` policy on the Mac, which turns them off on v5.1231.0 or later.
- It sets the `disableMobileSimulatorTools` managed setting.

She should ask her administrator to remove every one of these that is set. An administrator who requires the sandbox can instead keep it and set `allowMobileSimulatorToolsOutsideSandbox` to `true`, knowing that build scripts and apps run by the simulator tools then execute on the Mac outside the sandbox.